**The model grader's job alongside a code grader**

The model grader is the component of a Claude prompt evaluation in which a model scores the response. When an evaluation uses both a model grader and a code grader, the model grader covers task following. That criterion has two parts: the response should address the user's task, and the code should be accurate. Format compliance and valid syntax are left to the code grader.